A real-estate listing service pulls floor-plan files from a partner's website and wants to send them to Claude Platform. The developer's first draft downloads each file to a temporary folder, reopens it, uploads it and deletes the copy.

The Anthropic TypeScript SDK (`@anthropic-ai/sdk`) makes the temporary folder unnecessary. A file upload parameter, such as `file` in `client.files.upload()`, accepts a `Response` from the built-in `fetch` directly:

```typescript
import Anthropic from "@anthropic-ai/sdk";

const client = new Anthropic();

await client.files.upload({
  file: await fetch("https://somesite/file")
});
```

Four forms work for these parameters: a web `File` instance, a `fetch` `Response`, a Node `fs.ReadStream`, and the value returned by the SDK's `toFile` helper. The listing service can use the `Response` form for partner downloads, and a stream from `fs.createReadStream()` for floor plans that already sit on its own disk.